The Catalyst by Zoho plugin is the official Claude Code plugin for Catalyst by Zoho, a full-stack serverless cloud platform. According to its listing in the Claude plugin marketplace, the plugin includes Skills, and these cover all Catalyst services, the SDKs, the CLI (command-line interface), architecture patterns, pricing and migration guides. The listing also names Zoho MCP tool-based resource management among the subjects that the Skills cover.